**Q: Our IAM policy for Claude Code already allows `bedrock:InvokeModel` and the other `bedrock:` actions, so we're covered for the Mantle endpoint too, right?**

No. Mantle, the Amazon Bedrock endpoint that serves Claude in the native Anthropic API shape, defines its own IAM actions with a `bedrock-mantle:` prefix. The `bedrock:` actions in the standard Claude Code policy do not extend to it.

Add two actions to the IAM identity that Claude Code uses:

- `bedrock-mantle:CreateInference`, which permits inference
- `bedrock-mantle:CountTokens`, which permits token counting

The AWS credentials themselves stay the same; only the policy attached to them needs the additions. AWS's service authorization reference lists every Mantle action if you need more than these two.